**The `case_study_picker` subagent**

`case_study_picker` is one of three specialist subagents in the Claude Cookbook's multiagent sales-proposal example, built on the Claude Managed Agents beta. It reads the local case-study library and selects the two best matches for a prospect. The example's library holds seven files, while a production version would have it reading hundreds. Since the picker does that reading as a subagent, the volume sits in its context and never crowds the coordinator agent that assembles the proposal.